**Teaching a general assistant how a bike shop diagnoses repairs**

A chain of bicycle shops runs an assistant for its mechanics. The answers are reasonable but generic. They ignore the shop's inspection order, its parts catalog and the habits that senior mechanics have built up over the years.

The developer can capture that knowledge in Agent Skills, which are reusable, filesystem-based resources that give Claude domain-specific expertise. That expertise comes as workflows, context and best practices, and it turns a general-purpose agent into a specialist.

In practice, the developer creates a directory with a `SKILL.md` file. The inspection order goes in as a workflow, and the senior mechanics' habits go in as best practices. The parts catalog can be bundled as a reference file that supplies context. Because the Skill is reusable, the same files serve every repair conversation where they are relevant.